**OK to validate Claude API beta names against a `name-YYYY-MM-DD` regex and normalize them?**

*I maintain an internal gateway and want to tidy up the `anthropic-beta` values that teams submit before forwarding them.*

Forward them untouched. The Claude API expects each beta feature name exactly as that feature's documentation gives it, so any rewriting, such as trimming the date or reformatting the label, risks producing a name the API rejects with a `400`.

A strict regex is also unsafe. `feature-name-YYYY-MM-DD` describes how beta names typically look; it isn't a rule that every name has to satisfy, so your check could block a legitimate beta that departs from it. If you want validation, compare against a list of names copied from the feature docs, for example `context-management-2025-06-27` for context editing.